Marcus works on a company's security team and has heard that Anthropic runs programs for people in his field, but he cannot remember what they are called or where their conditions are written down.

The Safeguards collection of the Claude Help Center names three security programs. The first is the Model Safety Bug Bounty Program, which has an article under that title. The second is the Cyber Verification Program: it has a main article plus a separate one, "Cyber Verification Program Security Requirements". The third is the Anthropic Cyber Defender Program, covered by "Anthropic Cyber Defender Program Requirements".

Because two of the three programs come with their own requirements, Marcus should read the matching requirements article for whichever one interests him. All of these articles are listed at https://support.claude.com/en/collections/4078535-safeguards.